**Q: My manager wants numbers. How do we tell whether a policy skill in Claude Code is working?**

Track two indicators. The leading one is the time between the policy owner approving a policy change and the updated skill merging, which you take from the pull request on the skill folder. The lagging one is the count of PR review findings that cite the policy. Once the skill is applying the policy as code gets written, those findings should fall toward zero. If they don't, there are two explanations to check: the skill isn't triggering, or its text has drifted from the official policy. Test the first by requesting the task in different ways and confirming that the skill loads.